Rohit is a product manager at a Bengaluru startup writing a comparison of shopping integrations for AI assistants. He needs an exact inventory of the actions each one exposes, not a marketing summary.

For Shop by Razorpay, a Claude marketplace listing for buying from Indian merchants, the count is 14 tools. A tool is a named action the integration makes available. The listing gives them in alphabetical order:

```
add_to_cart
apply_offer
clear_cart
complete_checkout
create_checkout
get_address
get_offers
get_order_status
get_product_details
remove_from_cart
remove_offer
search_products
update_cart_item
view_cart
```

In his comparison, Rohit can record that the set covers product search and details, cart management, offers, checkout and order status. That range matches Razorpay's stated aim for the listing, which is agentic commerce from product discovery to payments.